**Docfarm: what engagement data do I get on a shared link?**

The Claude marketplace listing for the Docfarm plugin names three things: who opens the link, the total number of page views, and the time spent per section. The first identifies readers, the second counts overall traffic, and the third shows how long readers stayed on each part of the document. A person who sends a proposal through a Docfarm link could see that it was opened and which sections held attention longest.